No beta header is needed to retrieve a plugin marketplace through the Claude API, provided the request sends `anthropic-version`. That version header becomes mandatory whenever the beta header is absent. For callers that do include a beta header, the value that Get Plugin Marketplace (`GET /v1/organizations/plugin_marketplaces/{marketplace_id}`, Plugins API, Claude Enterprise organizations only) accepts is `anthropic-beta: ce-plugins-2026-09-01`.